To see exactly which lines were edited for variant `v1` of a Claude-powered app, a reader of the `/claude-api build-eval` report uses the diff view under Harness Changes. That view needs a unified diff of the edited harness files, made against the real paths in the user's source tree and placed in the variant's directory. Only non-baseline variants need it, and the view is absent when it is left out. The report builder expects it as `change.patch`.